Paying more for input and output is the pricing consequence of an upgrade from Claude Sonnet 5 to Claude Opus 5.6. On the request side of the Messages API, forced tool calls and disabled thinking are unavailable on the Opus model, and calls that rely on the default effort get a lower level than they did on Claude Sonnet 5. When less thinking is wanted, the remaining control is a lower effort level. Other changes also apply.